Two suggested email sequences end very differently. One closes after 3-4 emails and 10-14 days on a last chance with a clear deadline, preceded by "We miss you" with a compelling reason to return, a reminder of missed value, and an incentive or exclusive offer. The other closes after 3-5 emails and 30 days on a goodbye with the door open, preceded by a friendly check-in on what went wrong, news since leaving, a special offer or incentive, and a feedback request regardless of return. They are the re-engagement and win-back templates in the email-sequence skill of Anthropic's Marketing plugin.